Tomás, a release manager for a public mapping SDK, notices that some pull requests get an automated Claude review and others don't. The run list shows no errors for the missing ones, so he has nothing to click on.

His reviews come from a Claude Code cloud scheduled task with a GitHub trigger, a research preview feature. When a pull request event doesn't start a session, he works through three checks:

1. Does the pull request come from a fork? Forks don't start sessions.
2. Is it a draft? By default, opening or updating a draft doesn't start one. Choosing **Ready for review** or **All pull request events** as the event starts a session when the draft is marked ready.
3. Because the repository is public, do the author and whoever caused the event both have write access?

Events skipped for these reasons never appear in the task's **History** list.